An administrator of a Claude Enterprise organization who wants to give one RBAC Group its own Claude Code managed settings, or to overwrite the settings that group already has, makes the same call in both cases. That call is Set RBAC Group Claude Code Managed Settings, a `POST` to `/v1/organizations/claude_code/managed_settings/rbac_groups/{rbac_group_id}` on the Claude API. Each request writes the settings of only the group named by `rbac_group_id`. This operation is part of the beta Claude Code Managed Settings API, so requests carry `anthropic-beta: ce-claude-code-managed-settings-2026-10-06`.